**Where can an admin block image and PDF links for a Claude organization?**

*Is there a switch for this? And does it also shut off web fetch?*

There is. On the **Capabilities** page of the Claude Console, an organization admin can turn off **Allow images and PDFs by URL**. It starts out on, and a change can take as long as an hour to apply. The setting exists only on three platforms: the Claude API, Claude Platform on AWS, and Claude Models on Google Cloud (Anthropic managed). It is not the control for web fetch. The same **Capabilities** page carries separate settings for web search, web fetch, and the MCP connector, so change those individually.